A console filling up with CORS 531 errors in a Zoom Video SDK web application usually reflects telemetry traffic only, and the core session and media are not blocked by it. That assessment comes from the Zoom plugin's web troubleshooting guide in anthropics/knowledge-work-plugins, which lists the problem among its custom waiting room pitfalls. CORS stands for cross-origin resource sharing, and the repeated errors in this case concern the host `log-external-gateway.zoom.us`.